Avoiding hallucinations and building complex prompts for industry use cases are the final chapter topics in Anthropic's GitHub course on prompting Claude. The first is the subject of Chapter 8 and the second of Chapter 9, after which the appendix comes. Both chapters are listed under Advanced, the third level of the Prompt Engineering Interactive Tutorial, whose README warns that it was written for retired models.